**Self-hosted runner: exit code of a refused on-demand runner**

The self-hosted runner had one of its exit codes changed in Claude Code 2.1.321. An on-demand runner that the server refuses because it is not needed now exits 0, where it previously exited 1. The cases listed for "not needed" are a session that has ended, a session that is paused and a work order that has been superseded.